**Q: Request has effort `max`. What effort does the fallback model run at?**

It depends on the fallback model. With the `server-side-fallback-2026-07-01` beta header on the Claude Messages API, a `fallbacks` entry that leaves out `output_config.effort` uses the request's `effort` when the entry's model supports that level with the attempt's `thinking`. The attempt runs at the fallback model's default effort instead if the request sets no `effort`, if the model doesn't support the level, or if the entry sets `effort` to `null`. Valid levels are `low`, `medium`, `high`, `xhigh` and `max`. This entry asks for the model's default:

```json
{"model": "<substitute model>", "output_config": {"effort": null}}
```